An accessibility-audit tool works in two phases. First, a designer and Claude Fable 5.2 go back and forth about which pages to cover and which issues matter most. Then the designer clicks Run, and the model works through two hundred templates alone for the afternoon. A single setting makes either the discussion sluggish or the long run underpowered.

No single choice is required, because effort levels can be mixed within one Claude Fable 5.2 workflow. Effort sets how much the model thinks and how long turns take. The tool can plan and iterate at `medium`, then raise effort to `high`, which suits long unattended runs, once Run is clicked.

Per-message effort (beta, on the platforms that offer it) makes the switch while keeping the prompt cache. Elsewhere, a new top-level `effort` value works but can invalidate cached messages.